Every night, an escape-room company's hint bot, running on Claude Haiku 5.5, writes its conversations to a database, reasoning included as `thinking` blocks. Two jobs read them back. The first resumes a team's paused game through the same account that handled it. The second, newly proposed, would re-send old games through an unrelated account that a franchise partner owns.

Only the second job needs attention. Claude Haiku 5.5 limits its thinking blocks to the producing account and accounts linked to it, and that limit matters solely when a stored conversation is replayed through a different account. Resuming a game in the original account is unaffected.

For the franchise job, each conversation should go back through the account that produced it, because the partner's account neither created those blocks nor is linked to the account that did.